**Manual MCP tunnel install. Where's the token? Where's the hostname?**

Both are on the tunnel detail page in the Claude Console. This applies to the Docker Compose flow without programmatic access for MCP tunnels on Claude Platform, which are in research preview.

Copy the **Domain** value, which looks like `abcd1234.tunnel.anthropic.com`. For the token, click the eye icon beside **Token** to fetch it, then use the copy icon. Export the two values in your shell:

```bash
export TUNNEL_DOMAIN=YOUR_TUNNEL_DOMAIN_HERE
export TUNNEL_TOKEN='eyJ...'
```

`TUNNEL_DOMAIN` is substituted into the server certificate and the proxy config as you generate them. `TUNNEL_TOKEN` is passed from the host environment to the `cloudflared` container.